A real-estate platform generates listing descriptions with an agent whose tools run on company servers. Each time a notification wakes the handler, the developer wants it to work through whatever jobs are waiting, and she is unsure how to fetch them.

The Python SDK for Claude Managed Agents (beta) offers a poller for self-hosted environments, an async iterator that yields claimed work items. Anthropic's sample webhook handler calls it after a `session.status_run_started` event to drain the queue:

```python
async for work in client.beta.environments.work.poller(
    environment_id=environment_id,
    environment_key=environment_key,
    block_ms=None,
    reclaim_older_than_ms=2000,
    drain=True,
    auto_stop=False,
):
    ...
```

Here `client` is an `anthropic.AsyncAnthropic` instance, and the ID and key come from `ANTHROPIC_ENVIRONMENT_ID` and `ANTHROPIC_ENVIRONMENT_KEY`. In place of the ellipsis, the loop body hands each `work` item to `handle_item()`, which downloads skills, runs tool calls and posts results back.